**My Claude browser agent works in a scratch browser. What has to be in place before I promote it to something real?**

Do two things first, whichever driver (the class that operates the browser) you use with the beta browser toolset in Anthropic's Python or TypeScript SDK.

First, write a URL policy. It's a check you configure for calls such as `navigate`, and if you supply none, the SDK checks no URL at all.

Second, look at what the browser profile is logged in to. The profile shouldn't be signed in to any account whose data or actions you wouldn't hand to Claude.

Only a throwaway browser is exempt from these two steps. Partner drivers from Browser Use, Browserbase, or E2B need them just as a driver you wrote yourself does.